The Campaign Monitor connector for Claude, which links Claude to the Campaign Monitor marketing platform, has stated limits on what it can do. It can't send or schedule campaigns, it can't change subscribers or billing, and it can't export subscriber data. Its view is also bounded by the user's own access: it only sees what that user can already see in Campaign Monitor.